An identifier that starts with `wrkspc_` is a workspace ID, and the Claude API expects one on raw HTTP requests made with an API key scoped to the whole organization. A developer holding such a key passes the ID in its own request header. That rule stops at the Admin API, whose requests refuse a workspace ID header and have to be sent without it. The header that carries the `wrkspc_` value is named `anthropic-workspace-id`.

```bash
curl https://api.anthropic.com/v1/messages \
  -H "Content-Type: application/json" \
  -H "x-api-key: $ANTHROPIC_API_KEY" \
  -H "anthropic-version: 2026-10-21" \
  -H "anthropic-workspace-id: wrkspc_..." \
  -d '{"model":"claude-opus-5-6","max_tokens":16000,"messages":[{"role":"user","content":"Hello"}]}'
```